**I'm new to this and want to try the RIA Sign plugin in Claude. If I ask it to send a document just to see what happens, that's only a dry run, isn't it? And how do I log in?**

It isn't a dry run. Sending a document through the RIA Sign plugin dispatches real WhatsApp messages to the signers, so anyone you name as a signer is actually contacted. Check the recipients before you send. For logging in, the plugin authenticates with OAuth using your RIA Sign account. The account is needed on your side as the sender; the signers themselves need no account and no app install to sign.